**Q: Any advice on writing a better request for /ux-copy, the UX writing skill in Anthropic's Design plugin?**

The skill itself offers three tips. The first is to be specific about context: "Error message when payment fails" is a better request than "error message". The second is to share your brand voice so the tone can be matched, with a description such as "We're professional but warm". The third is to consider the user's emotional state, since error messages need empathy while success messages can celebrate.

A request using the first two tips could look like this:

```
/ux-copy Error message when payment fails. We're professional but warm.
```

The skill is in the anthropics/knowledge-work-plugins repository on GitHub.